# Choosing how to drive the Ruby tool runner when compaction is involved

The Anthropic Ruby SDK's beta tool runner can be advanced in several ways. With the `compact-2026-09-04` beta, `#compact_before_next_turn` schedules a summary that replaces the messages, and the driving method affects how you handle it.

| Need | Method | Compaction response |
|---|---|---|
| React to each finished message | `#each_message` | Yielded to the block |
| Show output in real time | `#each_streaming` | Yielded to the block |
| Step one message at a time | `#next_message` | Returned |

When you only want the results at the end, `#run_until_finished` lets the conversation finish and hands back all messages at once. It also works after a few manual `#next_message` and `#feed_messages` steps.

**With a block method,** remember that the compaction response is about to replace the messages. While handling it, `#feed_messages` and `runner.params = …` with different `messages` raise an `ArgumentError`, and in-place edits to the array go undetected. Other params can still change. Leaving the block with `break` skips a pending compaction.

**With `#next_message`,** the method only returns the last message once the run has finished. Compacting after it takes `#compact_before_next_turn` plus one more `#next_message`.

**With `max_iterations`,** the compaction response doesn't count towards the limit, but a run that stops at the limit skips the pending compaction.

Timing rules: a call on the last turn compacts and then stops, and a call before the first request makes the compaction the first request unless a turn is paused. A skip with a warning happens when the final turn was cut short with unrun tool calls (`stop_reason: :max_tokens`, for example). With the resumption beta, it also happens when that turn's last complete block is thinking or a server tool's call or result, unless you appended a message to the thread after it.